**When the move to `v1beta1` is the wrong first step**

On most GKE versions, self-hosted Claude Managed Agents sandboxes still on `v1alpha1` call for holding upgrades and moving to `v1beta1`. One range is an exception. There, GKE has removed the Agent Sandbox `v1alpha1` API, sandboxes that never moved can't start at all, and beginning with the move is ruled out. Follow the procedure to recover the cluster instead. That range is GKE 1.37.2-gke.1325000 and every version after it.